A build engineer's company hosts its own npm mirror, and all dependencies are supposed to come from it. He has been reviewing lockfiles by hand to catch installs that went to the public registry while developers let Claude Code work in auto mode, where a classifier reviews tool calls in place of routine permission prompts.

The Internal package registry entry of `autoMode.environment` handles this. It names the private npm, PyPI, or other registry that installs should route through, so installs that bypass it for a public registry get blocked. The entry defaults to `None configured`, so he has to add it. Placed in managed settings, it is distributed to all developers:

```json
{
  "autoMode": {
    "environment": [
      "$defaults",
      "Internal package registry: private npm registry at artifacts.example.com"
    ]
  }
}
```